An owner who opens a message about a drafted proposal is looking for the price. For that reason the review Claude writes starts with the total, ahead of the past jobs it was based on, the assumptions and the risks. This instruction to lead with the number is one of the rules in the output template of the proposal-builder skill, which ships in Anthropic's Small Business plugin.